When a session's child process is running but stuck on a Claude Code self-hosted runner, you limit that session with `--kill-session-after-min`. The startup timeout won't help after initialization, because the runner drops that count once the child has initialized. From then on, the decision to release the slot belongs to the idle setting, `--release-idle-session-min`. The runner is the process that executes cloud sessions on your own hosts, part of the self-hosted environments feature that Team and Enterprise plans have in public beta.

```bash
claude self-hosted-runner --kill-session-after-min 120
```